The commercial director of an appliance retailer has a fixed headcount and rising message volume. Before trying an automated sales platform, she wants reported results: do more chats turn into sales, and can the same staff cope with more customers?

The Claude Platform case study on Vambe, a Chilean startup whose Claude-powered platform automates sales on WhatsApp and Instagram, reports on both. Vambe's customers saw 40-60% higher conversion rates than with their previous sales processes, a baseline that included both manual workflows and prior AI models. They could also handle two to three times more customer volume with the same team size. The case study links these gains to more reliable handoffs between AI agents, which let agents handle multi-step workflows.